**Haiku options for browser use?**

There is one: Claude Haiku 5.5. No other Haiku model appears in the support lists for the browser use tool, the client toolset (`browser_toolset_20260801`) that lets Claude read and interact with webpages in a browser your application operates. Claude Haiku 5.5 is available with the tool through the Messages API on Amazon Bedrock (bedrock-runtime), on Claude Platform on AWS, and on Microsoft Foundry (hosted on Azure). Those three platforms list different numbers of models overall (13, 11, and 7), but Claude Haiku 5.5 is on each of them, so a Haiku-based browsing agent doesn't need a model change between them.